`ANTHROPIC_API_KEY` takes priority over a token: while that environment variable is set, the Claude Platform SDK and the `ant` CLI use the key. Unset it before working with an `org:admin` token for a Claude Console organization, then export the token from the signed-in `admin` profile:

```bash
unset ANTHROPIC_API_KEY
export ANTHROPIC_AUTH_TOKEN=$(ant auth print-credentials \
  --profile admin --access-token)
```

In that shell, both clients send the exported token on every call, whichever CLI profile is active.